Duplicate-key counting in the Claude for Manufacturing data-consolidate skill is based on the rows that collide at the tab's grain, the set of fields that should identify a row, and the count comes from the query. Claude is told to give two numbers: how many rows the key has, and how many collide. In the reference's example, WO-88201 has three rows. Two of them, 509 and 480 good, are both on the 07:00 shift and form the duplicate, while the 95 on the 23:00 shift belongs to its own shift.